**GitLab error messages in Claude organization plugin marketplaces**

Team and Enterprise plan owners can sync a plugin marketplace from gitlab.com or from a self-managed GitLab instance. Each message below points to a particular cause.

*"No GitLab instance is configured for your organization yet. Add one in Organization settings > Git providers, then come back here"*
Every GitLab host, gitlab.com included, needs a GitLab configuration before a marketplace can be added. Create it in Organization settings > Git providers.

*"This URL isn't on a configured GitLab instance"*
The hostname in the URL has to match a configured GitLab hostname exactly.

*"Failed to create marketplace. Try again." on a gitlab.com project*
Check the project's visibility. It must be private or internal, because public gitlab.com projects can't serve as organization marketplaces.

*The connection test fails at Reach host*
Examples include "The hostname couldn't be resolved," "The connection was refused," and "GitLab didn't respond in time." Confirm that the instance is reachable from the public internet over HTTPS and that your firewall allows Anthropic's outbound IP addresses. Make the same checks when adding a marketplace on a self-managed instance fails with a generic error.

*"A secure connection couldn't be established"*
The CA certificate is usually missing or wrong.

*Errors beginning "Authentication to … failed" or "Access denied"*
The access token has expired, has been revoked, or lacks a required scope or role. Create a new token and paste it into the configuration under Edit > Access token.